**Tools in Claude Managed Agents**

*I know tool use in the Messages API pretty well. Moving to Claude Managed Agents, do I start with no tools and define custom ones exactly as before?*

Neither assumption is safe. Claude Managed Agents comes with a built-in toolset, and Claude uses those tools autonomously within a session, so you aren't starting from an empty list. Custom tools are supported too, but Managed Agents has its own way of adding them. Follow the Managed Agents method when you bring your own tools over, instead of assuming that the Messages API approach of passing definitions in the `tools` parameter carries across unchanged.